Hobbyists spend hours with an aquarium-care chatbot discussing water chemistry. Its developer is picking a Claude model and has one firm requirement: older messages must be summarized while the user keeps chatting.

That capability is background compaction, in beta under `compact-2026-09-04`. These models support it:

- Opus: `claude-opus-5-6`, `claude-opus-5-5`, `claude-opus-5`, `claude-opus-4-8`, `claude-opus-4-7`, `claude-opus-4-6`
- Sonnet: `claude-sonnet-5-6`, `claude-sonnet-5-5`, `claude-sonnet-5`, `claude-sonnet-4-6`
- Haiku: `claude-haiku-5-5`
- Fable: `claude-fable-5-2`, `claude-fable-5-1`, `claude-fable-5`
- Mythos: `claude-mythos-5-2`, `claude-mythos-5-1`, `claude-mythos-5`, `claude-mythos-preview`

All eighteen are available for the feature on the Claude API's Messages API. Other platforms may carry a shorter list: on Amazon Bedrock's Messages API, for instance, it includes Claude Opus 5.5 and Claude Haiku 5.5 but omits Claude Opus 5.6 and Claude Sonnet 4.6. If the aquarium bot might move to a cloud platform, that platform's list belongs in the decision.